Rafael's team avoids long-lived keys, so their self-hosted Agent Proxy for Claude Code signs in to Google Cloud with Workload Identity Federation. He now wants sessions to call an internal service that expects a Google ID token, and his current credential file doesn't get him one.

ID tokens with federation have two extra requirements. First, the credential file must contain `service_account_impersonation_url`. Second, the federated principal needs the Service Account Token Creator role on the service account.

The same role applies to a credential file that uses service account impersonation: there, the source credentials need Service Account Token Creator on the service account. Rafael adds the field, grants the role to the federated principal, and sends a test request, because the proxy starts even when the file is bad.